A graduate student, Hana, is using Claude Code to clean up analysis scripts the night before a deadline. The screen stops changing and nothing she types gets a response. She hesitates to close the window, because the session holds two hours of discussion about her data.

When Claude Code seems unresponsive, the first step is to press Ctrl+C, which attempts to cancel the current operation. If it stays unresponsive, she may need to close the terminal and restart.

After opening a new terminal, Hana changes to the same directory she was working in and runs:

```bash
claude --resume
```

Run in that same directory, `claude --resume` picks the session back up.